Keeping every deck and doc consistent across an entire organization is the purpose that Gamma's Claude Marketplace listing assigns to a set of branding features, grouped under the heading "Stay on brand at scale." The features named for this are brand kits, workspace templates and smart layouts, all part of the Gamma visual communication platform.